**What `Vertex` in a client name means**

A repository might contain `VertexBackend` in Java, `vertex.WithGoogleAuth()` in Go, `Anthropic::VertexClient` in Ruby, `Anthropic\Vertex\Client` in PHP or `AnthropicVertexClient` in C#. The common word is `Vertex` (all lowercase in Go), which every Anthropic SDK puts in this client's name. These are forms of `AnthropicVertex`, and code that uses them calls Claude Models on Google Cloud (Google managed), which Google operates within Agent Platform.